**Questions and answers on the AI-native SDLC**

*What does Anthropic mean by an AI-native SDLC?*
Anthropic's AI-native SDLC playbook, dated August 21, 2026, describes it as a reimagined software development lifecycle that "combines the old control objectives with new enforcement." The linear flow becomes a loop, AI is embedded at each point, and handover between phases is automated.

*Is the agentic SDLC something different?*
No. According to the playbook, the agentic SDLC, the AI SDLC and agentic software development are other labels for the same shift.

*Why does the lifecycle need to change?*
The playbook argues that writing code is no longer the most time-consuming and expensive stage, though the traditional process was built for the era when it was. PRDs, estimation rituals and product security reviews forced alignment across what could be weeks, months or quarters of development. Traditional controls also presume that humans carry out every step.

*What does the mismatch look like in practice?*
Security is the playbook's example. A security team is sized to human output, so multiplied output from agents leads either to a longer review queue or to under-reviewed code being shipped. Since a regulated organization cannot accept either result, its security and policy checks have to match the agents' pace.

*Must an organization convert everything at once, starting at Plan?*
It need not. Most organizations, the playbook says, sit somewhere between the traditional and AI-native extremes. Its guidance comes as modular plays across six non-linear stages (Plan, Design, Build, Test, Deploy, Maintain), and each play lists its dependencies under "Prerequisites." Adoption order differs from stage order, and any play with no dependency is a valid starting point.